# How to delegate documentation updates to a Claude Code cloud session

A Claude Code cloud session runs on cloud infrastructure rather than on your computer and works from a GitHub repository. It can generate or update technical documentation, including README files, API documentation, code comments, and user guides. These steps use a changelog as the example.

1. **Pick the repository.** It doesn't have to be on your machine. If you haven't cloned it, or don't want to set it up locally, the cloud session handles the environment setup for you.

2. **State the range, the categories, and the contents of each entry.** For example:

```
Update CHANGELOG.md with all changes since the v2.3.0 release:
  - Review commits on main branch since that tag.
  - Categorize changes into "Added", "Changed", "Fixed", and "Removed" sections.
  - Include the commit hash for each entry.
```

3. **Let Claude work on its own.** A changelog update suits the cloud because Claude can review the commit history independently and format entries without guidance. It reads through the commits, extracts the meaningful changes, and follows the changelog format you already use. The chore is tedious by hand but straightforward enough for Claude to finish without asking which commits to include or how to categorize them.

4. **Queue related work while you are there.** If you also have a README revision or an API documentation update that you don't want to handle right now, start those in the cloud too. Queuing tasks this way lets you batch similar work and delegate it while your attention is on something else.

5. **Review later.** Return when the tasks are complete and read through the results.